**Does `Client does not support tool capability` mean Claude lacks app tools?**

*My MCP App view throws `Client does not support tool capability (required for tools/call)`. I figured my organization just doesn't have the feature.*

The error points at your own `App` object. The MCP Apps SDK throws it on an `App` that declared no `tools` capability, in two situations:

- The view calls `app.registerTool` for the first time after `connect()`.
- The view sets `onlisttools` or `oncalltool`.

The full message ends with `(required for tools/call)` or `(required for tools/list)`. Registering an app tool, meaning a tool in the view that Claude can call, before `connect()` makes the view declare the capability when it connects. Alternatively, pass `{ tools: { listChanged: true } }` as the second argument to the `App` constructor.